A new sourcing analyst asks how anyone can tell that a quote is complete enough to put in front of the buyer. She expects a box to tick. The supplier-quote-request skill of Claude for Manufacturing treats "ready for buyer review" as a derived status, never a checklist item of its own. It rests on four prerequisites, judged separately for each bid and each with its evidence:

1. Cost comparable: priced per unit at the quantity break, currency stated, and tooling and MOQ (minimum order quantity) known or flagged.
2. Supplier approved for this process, or its requalification named.
3. Delivery evidenced: a lead time that meets the first article date.
4. Technical and quality terms accepted: every mandated clause and the spec accepted as written.

The analyst can therefore trace any bid's status back to the evidence for each of the four.